**Checklist: keeping a private certificate authority working across Docker Compose upgrades**

Self-hosted Claude Managed Agents sends risk detection email only through an SMTP server whose certificate it trusts. When your own certificate authority signed that certificate, part of the Docker Compose setup has to be repeated at every upgrade.

**First-time setup**

If `.env` already sets `SSL_CERT_FILE`, add the certificate to the file that it names and go to the restart. Otherwise, do the following:

1. Save the certificate as `ca.pem` next to `docker-compose.yml`.
2. Run `chmod go+r ca.pem`.
3. In `docker-compose.yml`, uncomment the mount to `/etc/cma-server/ca.pem`. If the `cma-server` service defines its own `volumes:` list, put the mount there as well.
4. Add `SSL_CERT_FILE=/etc/cma-server/ca.pem` to `.env`.

**Restart after the change**

A restart fails a risk detection check that is running, so choose the moment. Work from a terminal that has no `ANTHROPIC_`, `CMA_`, `SSL_CERT_` or proxy variables set, and keep the `COMPOSE_FILE` value or `-f` options that the stack was started with.

```bash
docker compose up -d --force-recreate cma-server
docker compose ps cma-server
```

Expect `healthy`. For any other result, read the output of `docker compose logs migrate cma-server`.

**At each upgrade, before the new stack starts**

1. Copy `ca.pem` over.
2. Repeat the edits to `docker-compose.yml`, including the mount in the service's own `volumes:` list if it has one.

**Confirm that email is on**

Look for `risk detection digest email: on` in the startup log. That text shows that the server uses the email settings.